# Release digest: Claude Code on June 30 and July 1, 2026

Two consecutive Claude Code releases brought a new default model, a general availability announcement, a new skill and a different default for delegation.

**June 30, version 2.1.197.** This release introduced Claude Sonnet 5 and made it the default model in Claude Code. The model's context window was a native 1M tokens. Promotional pricing was set at $2/$10 per Mtok (million tokens) and was announced as lasting through August 31. Users had to update to 2.1.197 to get access.

**July 1, version 2.1.198.** Three items stood out for everyday use.

Claude in Chrome reached general availability with this version.

A skill called `/dataviz` was added for people building charts and dashboards. Besides design guidance, it included a runnable validator for color palettes.

Subagents, the agents to which Claude hands delegated tasks, switched to running in the background by default. Claude continued its own work in the meantime and received a notification when a subagent finished. The behavior had been rolling out gradually, and 2.1.198 made it the default.

| Item | Version | Date |
|---|---|---|
| Claude Sonnet 5 as default model | 2.1.197 | June 30, 2026 |
| Claude in Chrome generally available | 2.1.198 | July 1, 2026 |
| `/dataviz` skill | 2.1.198 | July 1, 2026 |
| Background subagents by default | 2.1.198 | July 1, 2026 |